**Lab exercise: give an agent an advisor and watch it consult**

This exercise uses Claude Managed Agents (beta) and the Python SDK, which sets the `managed-agents-2026-04-01` beta header on `client.beta.agents` calls. You will build an agent that writes code itself and can ask an advisor model for direction in the middle of a turn, for instance while planning, when stuck, or for a review before it finishes.

**Part 1: create the agent.**

```python
agent = client.beta.agents.create(
    name="Backend engineer",
    model="claude-sonnet-5-6",
    system="You implement backend features end to end.",
    multiagent={
        "type": "multiagent_20261001",
        "advisor": {"type": "enabled", "model": "claude-opus-5-6"},
        "subagents": {"type": "disabled"},
        "workflows": {"type": "disabled"},
    },
)
```

The last two members are needed because `subagents` and `workflows` default to on under `multiagent_20261001`. The `advisor` member is complete as written. It takes `type` and `model` and nothing else, so there is no `max_uses`, `max_tokens` or `caching` to add.

**Part 2: observe.** Run a session and note the event types whenever a consultation happens. You will usually see `session.thread_created`, `session.thread_status_running`, `agent.thread_message_received`, `session.thread_status_idle` (`stop_reason: end_turn`) and `session.thread_status_terminated`. If the message event shows up after idle or terminated, nothing is wrong, since its position is not guaranteed.

**Part 3: inspect the advice.** The delivered content reads `[{"type": "redacted"}]`. Claude Opus 5.6, the default advisor choice, is a redacted advisor: the agent reads the advice on the server and your client does not see the text.

**Extension.** Change the agent's `model` to `claude-fable-5-2`. The advisor's `model` must change too, because agents on Claude Fable 5.2 or Claude Mythos 5.2 take only `claude-fable-5-2` or `claude-mythos-5-2` as advisor.